A customer can match Anthropic's list, get flagged as eligible by their platform, and still be turned down for Enterprise Frontier Safeguards (EFS). The reason is that each stage does a separate job. For a customer holding a direct agreement with the platform, the eligibility list settles eligibility only. The platform then has to mark the user profile, because listing carries no approval with it. The final stage is Anthropic's approval decision on that user profile, which usually arrives within seconds.